After copying the same paragraph into a third workflow file, a paraplanner customizing Claude for Financial Advisors decides there must be a way to write it once and reuse it.

There is, and Anthropic's plugin calls it a partial. Partials are passages that several skills share, kept in the `partials/` folder. A partial is attached wherever a skill's `SKILL.md` names it with this form of reference:

```
@${CLAUDE_PLUGIN_ROOT}/partials/<path>
```

So the paraplanner moves the paragraph into a file under `partials/` and, in each `SKILL.md` that needs it, writes that reference with the file's path in place of `<path>`. Text describing one provider's system is the exception to watch for: it belongs in `providers/`, whose files, unlike partials, are not attached when a skill loads.